Computer use on the Claude API splits the work between two parties:

- **Your application** provides the desktop environment and executes every action that Claude requests.
- **Anthropic** processes the screenshots and action requests in real time.

Two things fall outside Anthropic's part: it does not host the environment, and it does not retain the data. A requested click or keystroke therefore has no effect on the desktop until your application performs it.